A bakery owner wants to see what money will come in and go out over the next three months, and she wants something she can read quickly plus a file she can pass to her accountant. The cash-flow-snapshot skill is built for this. It belongs to Anthropic's Small Business plugin, kept in the anthropics/knowledge-work-plugins GitHub repository.

The skill produces a 30/60/90-day cash flow forecast. Each estimate carries a percentage-variance confidence band, meaning a low and a high figure around the expected one, and the forecast comes with risk flags that name specific problems. The output has two parts: a concise summary in the chat and a downloadable XLSX workbook, which is made with the xlsx skill. The plugin states that it does not provide financial advice and that its outputs should be reviewed by the owner and, where appropriate, a qualified professional before use.